**Guardrails in the `employment-legal` plugin**

The `employment-legal` plugin in Anthropic's anthropics/claude-for-legal repository has three guardrails, according to its README. First, citations carry a tag for their origin, so the reader knows which came from a research tool and which need checking. Second, privilege markers are applied conservatively "so nothing waives by accident." Third, consequential actions, namely filing, sending and executing, are gated behind explicit confirmation.